**Q: Blurry invoice photo, total half hidden by glare. Does the ap-processor skill have Claude estimate it?**

No. The ap-processor (accounts payable) skill in Anthropic's Small Business plugin tells Claude to report the total as unreadable, say which fields are clear, and ask the owner for the figure or a better photo. Its bad example reports USD 1,847.00 when only "1,84" was visible. The good version reads:

```
Watsco, invoice 40218 — total unreadable, glare across the amount block.
Vendor, date, and PO are clear. Send me the figure or a better photo and
this one's ready.
```

The skill's reasoning is that the extracted total flows into the coded entry, the payment run and the cash forecast. A confident wrong number is worse than a blank, it says, because nobody checks a number that looks fine.